Turning on async tools in Claude Managed Agents affects the client as much as the agent. The agent gains the ability to work while tool calls run, and the client has to answer those calls in a different way. For this reason the feature is meant for new sessions and new deployments, and it should stay off when the client already exists. Developers who want to adapt such a client should first read "Update an existing client" in the async tools documentation for Claude Managed Agents.